**Troubleshooting: output from the Level 3 evaluation in the Claude Cookbook RAG guide**

These entries cover the Python evaluation of the Level 3 pipeline (summary indexing plus re-ranking with Claude) in the Claude Cookbook guide "Retrieval augmented generation" of July 2, 2024. Figures come from the recorded run, in which Claude 3 Haiku generated answers and Claude 3.5 Sonnet judged them.

**The log is full of lines like `1, 5, 15` followed by `[1, 5, 15]`.** The first line is the re-ranking step's raw output, a comma-separated list of document indices, and the second is the parsed list. Three documents chosen from a pool of up to 20 initially retrieved candidates was typical.

**One question shows only `0` and `[0]`.** In the recorded run this happened when just one candidate was retrieved.

**The metrics keep changing.** Precision, recall and Mean Reciprocal Rank (MRR) are printed as running averages every 10 items, for example "Processed 60/100 items. Current Avg Precision: 0.4444, Avg Recall: 0.7194, Avg MRR: 0.8889". Only the 100/100 line covers the full set.

**Progress slows sharply after retrieval.** The 100 retrieval questions finished in about 1 minute 29 seconds, close to one per second, while end-to-end questions took about 5 to 6.5 seconds each. Full runs may also hit rate limits depending on your usage tier, and you can skip the full end-to-end evaluation to conserve tokens.

**XML blocks appear during the end-to-end phase.** These are the judge's replies after comparing a Generated Answer with the reference Correct Answer. They take the shape `<content><explanation>...</explanation><is_correct>true</is_correct></content>`, with the reasoning first and the verdict last.